**Q: New to this. My Claude Code usage report from the session-report plugin can show findings in different colors. Red means waste, green means healthy and blue is just neutral, right?**

That's right. Anthropic's session-report skill defines three classes for the one-line findings in its HTML report, and each one has a color:

- `.take bad` is for waste or anomalies and appears in red.
- `.take good` is for healthy signals and appears in green.
- `.take info` is for neutral facts and appears in blue.

The class is set on the outer element of each finding, so a finding about waste opens with `<div class="take bad">`.